**One run, step by step: a webhook reaches an always-on agent**

This walkthrough follows a custom-built agent as laid out in Anthropic's guide "Building always-on agents". A run is one period of agent work, and a session is the transcript of messages and tool calls that the run works inside.

1. **An event arrives.** Every run starts with an event from the inbox, the durable list that event sources write to. Here the event is a webhook, but it could equally be a user message or a timer.
2. **The worker wakes the agent.** This background service picks up the event and kicks off a run in a new or existing session.
3. **Context loads.** The system prompt, tool definitions and memory files come first. Because every run includes this overhead, Anthropic recommends keeping it lean and using prompt caching to lower costs. A new session adds only the triggering events, while an existing one brings back its earlier messages and tool calls.
4. **The agent reads memory for a baseline.** In the guide's example directory, `instructions.md`, `index.md` and `reported.md` load at the start of every run, and the `notes/` and `progress/` folders are read when needed.
5. **It acts within its permissions.** Under the recommended credential pattern, its requests leave without passwords or access tokens. A proxy outside the agent's environment adds the real credentials and forwards them.
6. **It updates memory** with anything it has learned.
7. **The run ends.** In this case the agent pushes a row to the outbox, the table of outgoing messages, and a service called the dispatcher delivers it. The other two possible endings are sending nothing and using a deferred tool call to ask for permission or input.

Most always-on agents can replace the outbox with a "send" tool that delivers directly. The formal version is only needed for pacing messages or recovering from errors.